**Q: I have the ID of someone on our Anthropic organization. Is there an API call that gives me just that one person's record?**

Yes. The Claude API has a Get User endpoint, found among its beta organization endpoints, that does exactly this. You send a GET request to `/v1/organizations/users/{user_id}`, put the person's user ID in place of `{user_id}`, and the call retrieves that one member of the organization.

The full address looks like this:

```
GET https://api.anthropic.com/v1/organizations/users/{user_id}
```

The lookup key is the user ID, so you need that value before you make the request.